An engineer has inherited a language-learning app from a colleague who left the company. He doesn't know how many purchase items exist, whether they are in good shape, or how the purchase backend was configured.

In the RevenueCat plugin for Claude Code, one command gives him a quick overview of the project configuration:

```
/rc:status
```

The overview reports counts and health indicators for four kinds of objects: apps, products, entitlements, and offerings. The counts tell him how much of each the previous developer set up, and the health indicators give him a first read on their state. The plugin's marketplace listing suggests `/rc:status` as the prompt to try for seeing a project overview.